**Getting or updating a CRC API Connector's private key**

Working with the private key of a Zoom Conference Room Connector (CRC) API Connector involves different scopes from working with the connector. In the Zoom plugin's granular scopes reference, "Get an API Connector" is listed under `crc:read:apiconnector`, but "Get an API Connector's private key" is listed under `crc:read:apiconnector_private_key`. Likewise, "Update an API Connector's private key" is listed under `crc:update:apiconnector_private_key`. Both key scopes end in `:admin` or `:master`.